# Retry or stop? A policy for Claude Enterprise Admin API automation

A blanket retry wrapper treats every surprise alike. Automation that manages Claude Enterprise users meets four signals that call for different handling.

**429 Too Many Requests: slow down, then resend.** A rate limit was exceeded. Identify which one. Creating invites is capped at 1,200 requests per hour. The remaining Admin API endpoints draw on a shared 100 requests per minute for each organization, so other jobs in the same organization spend from that allowance too.

**`role_ids` is `null` on a group: read again.** This field lists the IDs of the custom roles attached to a group. It comes back `null` when role data was temporarily unavailable, which a wrapper watching only status codes can miss. An empty array, `[]`, is a real answer meaning no roles, and needs no retry.

**400 on invite creation with no free seat: stop and free one.** On plans that draw members from a finite pool of purchased seats, each pending invite already holds a seat, and the API does not buy more. Resending with a different tier is impossible, because the create-invite endpoint has no seat or tier parameter and picks the lowest tier with availability on its own. Capacity comes back when an invite is withdrawn or expires, or when a member is removed.

**404 while resolving a role ID from a group: check whose role it is.** The custom role endpoints turn the IDs in `role_ids` into names and permissions. Since groups span the parent organization while each organization maintains a separate role catalog, a role owned by another organization under the same parent returns 404 for your key. Repeating the call with that key does not change the ownership, so log the ID and proceed.